A backend developer's inventory tool checks the ID of every encryption key registration with a pattern that demands the prefix `ekey_`. It worked in all her earlier tests. After her team starts using Claude Platform on AWS, the tool rejects an ID that begins with `arn:aws:kms:`.

The pattern is too narrow. In the Claude API's beta external keys feature, Create External Key (`POST /v1/organizations/external_keys`) returns a config whose `id` is a string. It is a tagged ID prefixed `ekey_`, or, on Claude Platform on AWS, it can be an AWS KMS key's ARN. The two shapes look like this:

```
ekey_01SDCCSbTxrXDpWc1phhtcfK
arn:aws:kms:us-east-1:111122223333:key/abcd1234-5678-90ab-cdef-000011112222
```

She fixes the tool by accepting both forms when it runs against Claude Platform on AWS, and by making sure its ID column can store the longer ARN.